Dana runs a flower shop and pays for Canva Pro. She asks Claude to fill a branded layout with her Mother's Day offer, and Canva refuses the request as if she were not allowed to make it.

In the Canva Connect API reference of the canva-creator skill, from Anthropic's small-business plugin, this refusal is `PERMISSION_DENIED`. It has two possible meanings: a scope (a permission granted through OAuth 2.0) is missing, or the Canva account is on the wrong tier. The skill tells Claude to check the tier and to ask the user to reconnect Canva with the correct scopes.

The tier matters for Dana because the reference marks reading and autofilling brand templates as Enterprise features. The scopes it lists as needed are `design:content:read`, `design:content:write`, `asset:read`, `asset:write` and `brandtemplate:content:read`, and the last of these is Enterprise only.